Structured data organized by agency, document type, effective date and comment deadlines is what the regulatory-legal plugin's setup skill, `/regulatory-legal:cold-start-interview` in Anthropic's claude-for-legal repository, says it can get for US federal agencies from one stable primary source. When mapping free feeds to the regulators a user has named for watching, Claude is told to use that source by default for every federal regulator. It is the Federal Register API, found at federalregister.gov/api.